`com.anthropic.models.beta.sessions.events` is the Java SDK package that holds the beta classes for sending a user message to a Claude Managed Agents session. `BetaManagedAgentsUserMessageEventParams` describes the user message event. `EventSendParams` carries that event and is the argument passed, after the session ID, to `client.beta().sessions().events().send(...)`.

```java
import com.anthropic.models.beta.sessions.events.BetaManagedAgentsUserMessageEventParams;
import com.anthropic.models.beta.sessions.events.EventSendParams;
```